**Where can I run Claude Fable 5.2, and what model ID do I use?**

*We're spread over several clouds and I'd love to know how much config to fork.*

Very little. The ID `claude-fable-5-2` works on all of these:

- The Claude API, open to all customers
- Claude Platform on AWS
- Claude Models on Google Cloud (Anthropic managed)
- Claude Models on Google Cloud (Google managed)
- Claude in Microsoft Foundry, where it runs on Anthropic infrastructure

Amazon Bedrock offers Claude Fable 5.2 too, and that's your one fork. There you use an inference profile ID such as `global.anthropic.claude-fable-5-2`, on the `bedrock-runtime` endpoint only. Note that Claude Platform on AWS and Amazon Bedrock are separate offerings with different identifiers.